**SigV4 authentication for Retrieve a Credential on Claude Platform on AWS (beta)**

On Claude Platform on AWS, the curl call for Retrieve a Credential, which fetches one vault credential, authenticates with SigV4. It uses `--aws-sigv4` with the region, `--user` with the access key ID and secret access key, and an `x-amz-security-token` header with the session token. It also sends `anthropic-workspace-id`.

```bash
curl https://aws-external-anthropic.$AWS_REGION.api.aws/v1/vaults/$VAULT_ID/credentials/$CREDENTIAL_ID \
    -H 'anthropic-version: 2026-10-21' \
    -H 'anthropic-beta: managed-agents-2026-04-01' \
    --aws-sigv4 "aws:amz:$AWS_REGION:aws-external-anthropic" \
    --user "$AWS_ACCESS_KEY_ID:$AWS_SECRET_ACCESS_KEY" \
    -H "x-amz-security-token: $AWS_SESSION_TOKEN" \
    -H "anthropic-workspace-id: $ANTHROPIC_AWS_WORKSPACE_ID"
```